# Design note: network paths and configuration delivery for Claude Desktop on 3P with Workforce Identity

**Context.** This deployment runs Claude Desktop on 3P against Google Cloud's Agent Platform (formerly Vertex AI). Users authenticate through in-app Workforce Identity sign-in with the corporate identity provider (IdP), and the network allowlists egress by hostname.

**Sign-in path.** The app contacts two parties during sign-in. It runs an authorization-code-with-PKCE flow against the IdP in the system browser, and it then trades the resulting ID token for a Google Cloud access token at `sts.googleapis.com`. The IdP refresh token is stored encrypted with the operating system's secure storage.

**Inference path.** The region decides where inference traffic goes. Allowed values are a single region such as `us-east5`, the `eu` or `us` multi-region, or `global`. Because the app routes multi-regions and `global` to a different endpoint host, a later move from `us-east5` to `us` calls for a review of the allowlist.

**Delivery options for the project ID.** The key `inferenceVertexProjectId` (string, since Claude Desktop 1.2581.0) names the Google Cloud project used for Vertex AI inference. How it arrives determines whether users must consent:

- From an MDM profile, the local configuration file or the Enterprise Admin Console, it applies without approval.
- From a bootstrap server, it waits for the user's approval, except when machine-scoped device management set that server's address. The `trustBootstrapDelivery` key overrides this default.

**Decision.** Deliver the configuration through MDM. The **Export** button in the in-app configuration window generates the file to deploy: `.mobileconfig` for macOS and `.reg` for Windows.